# Decision guide: changing a federation issuer in the Claude API

A federation issuer is an organization's registration of an external OIDC identity provider. `POST /v1/organizations/federation_issuers/{federation_issuer_id}` applies a partial update to the issuer named by `federation_issuer_id`, and every body parameter is optional. Work through these questions before sending a change.

**Is the issuer archived?**
If so, stop. Updating an archived issuer returns HTTP 400, and the way forward is to create a new issuer.

**Which scopes do its rules use?**
An issuer that backs a federation rule with any scope besides `workspace:developer` or `workspace:inference` may need to be updated from a Console session.

**Is the key configuration what needs to change?**
Send `jwks`, and send it complete. The request as a whole is partial, but `jwks` is swapped in full: the new value replaces the entire JWKS configuration at once. The value is a JWKSDiscovery, a JWKSExplicitURL, a JWKSInline, or null.

**Has the provider's `iss` value changed?**
Send `issuer_url`, which replaces the value that the `iss` claim is matched against. Then check how the issuer finds its keys. In discovery mode with no `discovery_base`, the same URL is where Anthropic retrieves the OIDC discovery document and signing keys, so the JWKS source moves with it.

**Does the new URL point to a well-known shared platform?**
Look at the live rules under the issuer first. The change is rejected while even one of them would not constrain tenant identity.